Lena changed code in Anthropic's C# SDK that builds outgoing requests, including a header. Her draft test only checks that the call completes without throwing, and she suspects that proves little.

The CLAUDE.md guide of the anthropic-sdk-csharp repository says that for request-shaping code, what makes a test meaningful is asserting on the exact wire request, both body and headers. Lena rewrites the test to compare what was actually sent with what she expects. The guide adds that fixtures shouldn't enshrine shapes the real API would reject, so she checks that her sample request is one the Claude API would accept. One detail affects her header assertions: headers captured from a real socket arrive comma-folded into one line, so she expects a single comma-joined line in that case.